**Q: In my MCP App's script I connect to the host first and attach listeners afterward, like I do with most clients. Does the order matter?**

It does, and you should reverse it. `await app.connect()` performs the handshake between your MCP App UI and the host. Set `app.ontoolinput` and `app.ontoolresult` before that call so the first tool-input and tool-result notifications aren't missed. The MCP Apps quickstart, which uses the JavaScript `App` browser client from `@modelcontextprotocol/ext-apps@1.7.5`, connects last:

```js
const app = new App({ name: "Dice View", version: "1.0.0" });
let lastArgs = { sides: 6, count: 1 };
app.ontoolinput = ({ arguments: args }) => { if (args) lastArgs = { ...lastArgs, ...args }; };
app.ontoolresult = show;
await app.connect();
```

Here `show` is the quickstart's own function, which draws the dice from the result that the host pushes to the frame.